Trimming long, unreadable strings out of a conversation history breaks follow-up questions when Claude has used the web search tool on the Messages API. Those strings are required on later turns. The one attached to every search result is `encrypted_content`, and a request in which it is absent or changed fails with a 400 validation error. The one attached to every citation is `encrypted_index`, which also has to travel back:

```json
{
  "type": "web_search_result_location",
  "url": "https://en.wikipedia.org/wiki/Claude_Shannon",
  "title": "Claude Shannon - Wikipedia",
  "encrypted_index": "Eo8BCioIAhgBIiQyYjQ0OWJmZi1lNm..",
  "cited_text": "Claude Elwood Shannon (April 30, 1916 – February 24, 2001) was an American mathematician, electrical engineer, computer scientist, cryptographer and i..."
}
```

Resend the assistant's blocks untouched.